# Questions and answers: controlling a Claude Code mod's space from the keyboard

Mods are Claude Code plugins that can draw a pane (beside the transcript in a wide fullscreen terminal, above the prompt otherwise) or fill the band above the prompt. Except where noted, these keys apply while the pane or band has keyboard focus.

**The pane is too small. Can I enlarge it?**
Press Ctrl+X and then an arrow key. Left or Up grows the pane, and Right or Down returns the space. A pane next to the transcript will not widen past 45% of the terminal's width.

**How do I see rows that are cut off?**
When the content is taller than the pane or band, Up, Down, Page Up, Page Down, Home, and End all scroll it.

**Why do Up and Down sometimes move the focus instead?**
If the whole drawing fits, they move between controls. In a terminal `Input` (a text field), they travel through the field's rows first, then exit to the previous control from the first row or the next control from the last.

**How do I get back to the prompt?**
Esc returns the focus there. The pane stays open unless the mod set `closeOnEscape: true`, in which case Esc closes it too.

**How do I close a pane while my cursor is in its text field?**
Ctrl+X then X closes it, field focus or not.

**Can I hide the band?**
In the terminal, while a mod is drawing in it, Ctrl+X then Ctrl+A collapses the band to one row and expands it again. This sequence works from the prompt, the band, or a pane. In fullscreen rendering, clicking the `[-]` at the right end of the band's first row collapses it as well. To use different keys, bind them to the `abovePrompt:toggle` action.